**Before I connect QuickDesign to claude.ai, I want to check my understanding: QuickDesign's servers don't keep a readable copy of the access token, only a hash?**

That is what QuickDesign's skill documentation says. It states that tokens issued through its MCP OAuth flow, the login and consent process for the connector at `https://app.quickdesign.io/api/mcp`, are "stored hashed-at-rest server-side". In other words, the server's stored copy is a hash and not the token's original text. The documentation adds that the plaintext "lives only in claude.ai's secure storage". This is QuickDesign's own description, from the skill in the anthropics/claude-plugins-community repository. The same notes say you can revoke these tokens at any time from QuickDesign account settings or by removing the connector in claude.ai.